**Q: Say a new first-party credential option lands in the Anthropic TypeScript SDK. Do the platform clients pick it up, and could it slip in through `withOptions`?**

They don't pick it up, and `withOptions` offers no way around that. A platform client, such as those for Bedrock or Vertex, rejects any first-party credential option that it doesn't authenticate with. Its constructor starts with `rejectUnsupportedCredentials`, from `src/internal/utils/values.ts`, and names the options that it accepts. A new option isn't among those names, so it is rejected until the client opts in.

The same check covers `withOptions`, because the base `withOptions` runs the constructor again.